**Spotting that a champion has left an account in Common Room**

A former champion who moved on will not appear in a Common Room Contact query filtered by the company's domain, since it returns current employees only. The trace is in the Organization's `topContacts` list, which may retain people after they leave. For each name on that list that is missing from the query results, fetching `currentCompany` shows whether the person works elsewhere now, and those who do get flagged as departed. Newcomers are flagged from a recent `jobChangeDate`. Claude receives these instructions from the `account-research` skill in the Common Room plugin.